**Why the same request thinks on one model and not on another**

Send identical Messages API requests to Claude Opus 4.8 and Claude Opus 5.5, with no thinking settings in either, and only Opus 5.5 can think. The cause is the per-model default for a missing `thinking` field. That default is off on Opus 4.8, as on Opus 4.7, Opus 4.6, Opus 4.5, Sonnet 4.6 and Haiku 4.5. It is adaptive thinking (Claude decides whether and how much to think) on Opus 5.5, Opus 5.6, Opus 5, Sonnet 5.6, Sonnet 5.5, Sonnet 5, Haiku 5.5, Fable 5.2, Fable 5.1, Fable 5, Mythos 5.2, Mythos 5.1, Mythos 5 and Mythos Preview.